**Q: I'm adapting Anthropic's lesson-plan skill. Which basic fields does a social studies lesson put in the JSON, and when?**

At Step 5 (Output), the `k12-lesson-plan-creation` skill has Claude register content in the `shared` object of `lesson.json`, the file that holds the lesson's material. The basic social studies fields are these:

- `shared.subject` is set to `"Social Studies"`.
- `shared.standard_code` and `shared.standard_text` carry the standard, verbatim.
- `shared.supporting_question` holds the lesson's supporting question as one student-facing sentence.

Three more keys, `shared.vocabulary`, `shared.misconceptions` and `shared.look_fors`, are also registered, and they follow the schema defined in the skill's `references/lesson-json.md` file.